`file.sensitivity_labels.type` is the field that a label rule reads in each file frame, the message that Inference hooks for Claude Enterprise sends to an AI security server for a covered upload (file checks are in beta). It reports the outcome of reading Microsoft Purview sensitivity labels as one of four answers: `found`, `unreadable`, `not_applicable`, or `not_checked`. The response to each answer is the organization's policy, but the rule must define what happens for `not_checked` and `unreadable`. A value that the server doesn't know should be handled as `not_checked`.